**I'm putting together a checklist for our constrained product at Anthropic's Specialized Access tier. What should be on it?**

The access tier summary in the Anthropic Cyber Defender Program Requirements, which cover organizations approved to offer managed services or constrained products through the Cyber Verification Program, lists seven items for a Constrained Offering at Specialized Access:

1. Customer data kept separate.
2. Vulnerability management.
3. Misuse logging and monitoring.
4. A fallback if model access is suspended.
5. A pen test before general availability.
6. A written threat model.
7. A formal review for productizing with Specialized Access capability, plus any added requirements Anthropic sends in writing.

Treat the list as an outline. The table is only a summary, and the full requirements still apply, including details such as retaining logs for at least 90 days.